An outage of more than 4 hours in the frequent polling job leaves Security posture activities outside the 4-hour look-back window once polling of the Compliance API Activity Feed resumes. An activity that becomes queryable long after its `created_at`, up to 14 days, also escapes that short window. One mechanism recovers both kinds: running the same loop once a day with the window widened to 15 days. That run is the daily re-read.